**Comparison: Two Ways Data Reaches Claude Science**

Literature review, experiment planning, data management, data analysis, figure generation, and scientific writing are the six workflow archetypes that Anthropic's Claude Science app covers. Its starting thesis is to remove the toil between them, such as database schemas, format conversions, and package interop, while the scientist keeps the design decisions and the interpretation. Two routes by which its agents reach data can be set side by side.

| | Folders and native connections | Open scientific databases |
|---|---|---|
| Mechanism | Agents are pointed at any local folder or use native connections | Pre-built Python skills, if enabled |
| Examples | FASTQ files, AnnData objects, Seurat objects; S3, GCS, GitHub, institutional literature access | European Nucleotide Archive, Harmonizome |
| Availability | Once the app is installed | For certain major open scientific databases |

FASTQ data shows both routes. A scientist with FASTQ files in a local folder points an agent at that folder. A scientist who holds only an accession can rely on the `ena-database` skill, which retrieves raw sequence data (FASTQ reads, assemblies, sample metadata) from the European Nucleotide Archive.

On the database route, the scientist poses the question in plain language. Claude then writes and executes the query against the source of record, and the results come back with provenance. Asking what a gene is associated with, for instance, is the job of `harmonizome-database`, which uses Harmonizome to look across 170+ functional genomics resources at once.

The working environment is handled by the app: conda and pip environments are managed per specialist, and a reboot does not clear sessions, kernels, or artifacts. Information about network domains, connectors, and skills can be found in Settings.